`MessageParam::user` turns a string into a user turn for Claude's Messages API in the Anthropic Rust SDK. The resulting value goes into an array that is handed to `.messages(...)` on the request builder, next to the model (`Model::ClaudeOpus5_6`) and the max-tokens value. `MessageParam` is imported from `anthropic::types::messages` together with `MessageCreateParams` and `Model`, while `Client` comes from the crate root.

```rust
use anthropic::{Client, types::messages::{MessageCreateParams, MessageParam, Model}};

let question = MessageParam::user("How do tides generate power?");
let params = MessageCreateParams::builder()
    .model(Model::ClaudeOpus5_6)
    .max_tokens(1000)
    .messages([question])
    .build();
```